A paraplanner wants return figures for each private fund in a household's review, but the holdings table already has nine columns and would become unreadable with four more.

Anthropic's Claude for Financial Advisors plugin handles this in its alts-brief skill by giving performance a second table. It has one row per fund and a column each for the fund performance metrics IRR, TVPI, DPI and RVPI. A line above it says that the figures are the platform's own computations, as of the report date, and whether they are net or gross. A cell with no figure carries a missing-data marker: "not available" or "— pending [source]". If no fund has any of the four metrics, the second table is omitted. Each fund's line under the position table then names all four metrics with the marker and the platform's reason.